**Can the car rental desks start using the new agent?**

A car rental company moved its reservation agent's model calls to Amazon Bedrock overnight. The agent runs on a self-hosted Claude Managed Agents server, and the operations lead wants to know whether the morning shift can rely on it.

With the settings changed and the servers restarted, the first check is the server log:

```text
level=INFO msg="upstream credential resolved" provider=bedrock
```

This line reports one thing: the server found a credential for the provider, here Amazon Bedrock. Whether the company's account has a given model enabled is a separate question that the line leaves open. A missing model becomes visible only as a `session.error` event on the first turn that uses that model. The lead therefore runs one turn with each model that the reservation agents name and watches for that event before telling the desks to go ahead.